**Wiped a channel's Claude instructions, yet workspace rules still apply**

*Q: I ran this in Python and the response came back without instructions. So Claude is a blank slate in that channel now, right?*

```python
client = anthropic.Anthropic()

channel = client.beta.organization.claude_tag.slack_channels.update(
    "slch_011CZkZmRt4vNq8sHbYw2KdX",
    settings={"instructions": None},
)
```

No. You removed only what that Slack channel stored. In Claude Tag, instructions stack: a channel's own text is added to its workspace's text. That makes instructions the exception among workspace settings, which otherwise apply only in channels that don't set their own value. After your request, the inherited instructions are the only ones in effect, and the response has none because it reports stored settings. The Claude Tag API is in beta and limited to Claude Enterprise organizations.